**Q: Can we stop people from messaging Claude privately in Slack and keep it to channels? Who has the permission to do that?**

Yes. An Owner can turn off direct messages with Claude Tag, and the change covers the whole organization. If you don't hold the Owner role, ask someone who does.

It helps to know what you'd be switching off. A one-to-one DM with `@Claude` from a member who has connected a Claude account runs on that member's own claude.ai account with their personal connectors. In channels, Claude acts under service credentials of its own. With DMs turned off, the direct-message route is closed for the organization.